Before recording a series of interviews, an oral historian wants a plain answer to one question: which parts of the material ever leave the computer, and when?

The listing for Minutes Conversation Memory, a Claude marketplace plugin that records and transcribes conversations locally, treats audio and text differently. According to the listing, Minutes never uploads the user's audio. Meeting text can leave the device, but only when the user explicitly sends policy-authorized context, meaning text that the plugin's access policy allows, to a connected cloud agent or summarizer.

On the listing's account, then, the historian's sound recordings stay on the machine throughout. Transcript text goes out only if the historian takes the explicit step of sending it to a cloud agent or a cloud summarizer.